**Q: We run Python Agent SDK workers on several machines. How can a session that started on one host be resumed on another?**

Use `session_store` in `ClaudeAgentOptions`. It takes a `SessionStore` (default `None`) and mirrors session transcripts to an external backend, so another host can resume them.

A related option, `load_timeout_ms`, matters when the session is resumed. It is the timeout for `session_store.load()` and `list_subkeys()` during resume materialization. The value is in milliseconds, applies per call, and defaults to `60000`, which is 60 seconds. If your backend needs up to two minutes for one of those calls, set `load_timeout_ms=120000`.